Walking through Workload Identity Federation (WIF) service accounts, issuers or rules on Claude Platform doesn't require passing `next_page` cursors by hand, because the `ant` CLI and the Anthropic SDKs request later pages as needed. The construct that triggers this differs by language: `auto_pager()` in Rust, `auto_paging_each` in Ruby, `pagingEachItem()` in PHP, `autoPager()` in Java, `ListAutoPaging()` in Go, `Paginate()` in C#, `for await` in TypeScript and a plain `for` loop in Python, shown here:

```python
client = anthropic.Anthropic()

service_accounts = client.organization.service_accounts.list(limit=20)

for service_account in service_accounts:
    print(f"{service_account.id}: {service_account.name}")
```